The servers behind a climbing gym's class-booking agent log in to their database with a token instead of a stored password. Their connection string, copied from a colleague's other project, ends with an option that nobody on the team remembers adding: `channel_binding=require`. An upgrade of self-hosted Claude Managed Agents is planned for next week.

That option has to go. Whichever release you upgrade from, the server starts only if `channel_binding=require` is deleted from any connection string whose login uses a token or any other method besides a SCRAM password. The deletion rule doesn't cover logins that use a SCRAM password, so the deciding question for each string is how it authenticates.

Because the gym's login is token-based, the developer removes the option. She makes the edit in the new release's files, ahead of the upgrade, while the old release keeps running.